An engineer at a logistics firm in Lisbon budgets in euros and wonders whether the spending cap on his agent's sessions can be written in his own currency.

For now it cannot. In the `anthropic_beta_deployment` resource of the Anthropic Terraform provider, the cap is `budget.limit.max_list_cost`, the maximum list cost a session may accrue. Its required `currency` field takes an uppercase ISO-4217 currency code, and "USD" is the only currency currently supported. The accepted set is closed, and it grows only when a new currency is priced.

He therefore states the cap in US dollars, keeping the code in capitals and giving the required `amount` as a string in cents. This example caps a session at $5:

```terraform
max_list_cost = {
  amount   = "500"
  currency = "USD"
}
```